The value (r²+d²−R²)/2d is the x-coordinate of the intersection points of two circles of radii r and R whose centers are set at M=(0,0) and N=(d,0). Placing the origin at a center and an axis along a line in this way removes degrees of freedom, leaving algebra that is heavy but mechanical. `solver_heuristics.md`, in the math-olympiad plugin of Anthropic's claude-plugins-official repository, uses this example for the ugly but reliable method it names coordinate bash.